Working with GitHub repositories from Claude Code can be done in plain, natural-language requests, with authentication and API calls taken care of automatically. One condition comes first: the user's GitHub account has to be connected before those requests can begin. This is how the GitHub plugin, from the Claude plugin marketplace, is meant to be used.